A customer education manager runs a monthly onboarding webinar on Zoom. She wants a helper app that saves a reusable setup, shows the saved ones, and can view or remove the questionnaire attached to a session. Her engineer asks which permissions to plan for.

Four scopes apply, according to the granular scopes reference in the Zoom plugin from Anthropic's knowledge-work-plugins repository. Granular scopes are the OAuth permission strings listed against each Zoom API endpoint. For surveys, "Get a webinar survey" uses `webinar:read:survey` and "Delete a webinar survey" uses `webinar:delete:survey`. For templates, "Create a webinar template" uses `webinar:write:template` and "List webinar templates" uses `webinar:read:list_templates`.

Each one is also listed with `:admin` and `:master` variants, for example `webinar:write:template:admin` and `webinar:write:template:master`. Meeting surveys and templates have separate scopes that begin with `meeting:`, such as `meeting:read:survey`.